**Q: So the draft comes back from write-spec. Then what? Is the skill finished at that point, or does it carry on?**

It carries on into a final step called Review and Iterate. Once the product requirements document (PRD) has been generated, the write-spec skill in Anthropic's product-management plugin (anthropics/knowledge-work-plugins) instructs Claude to do three things. Claude is to ask whether any sections need adjustment, offer to expand on specific sections, and offer to create follow-up artifacts. The follow-up artifacts the skill names are a design brief, an engineering ticket breakdown and a stakeholder pitch.